**Q: When I save Claude Mythos 5.2 turns to my database, how much of each `thinking` block do I need to keep, and can any account resume the chat?**

Keep all of them exactly as received. Claude Mythos 5.2 `thinking` blocks go back to the Messages API unchanged on every turn, and that includes blocks that are empty, so your storage layer shouldn't filter or rewrite them.

Not every account can resume with the reasoning intact. When a request contains Claude Mythos 5.2 thinking blocks that another account produced, the API drops them. Replay each stored conversation through the account that produced it, or through an account linked to that one. If you work with more than one account, record which one produced each conversation.